**Timeline: The Clocks in a Drug Trial Protocol**

The clinical-trial-protocol skill in Anthropic's anthropics/healthcare repository writes several deadlines into Sections 10.5 and 10.6 of its preliminary protocols. For a Phase 2 or 3 drug study under 21 CFR 312, they fall in this order.

**Before the study: 30 days.** The investigational new drug application (IND) is submitted to the FDA for a 30-day review, and the study may proceed if there is no hold. Regulatory submissions belong to the sponsor. Approval by the institutional review board (IRB) and informed consent under 21 CFR 50 are also required, and both IRB submissions and consent fall to the Principal Investigator (PI).

**After a serious adverse event (SAE): 24 hours.** The PI reports the SAE to the sponsor within 24 hours. The report to the IRB follows the IRB's timeline.

**Safety reports: 7 or 15 days.** Fatal or life-threatening events carry the 7-day deadline, and unexpected related SAEs carry the 15-day one. Safety reporting is among the sponsor's duties.

**Quarterly, semi-annually or annually.** Where a data and safety monitoring board (DSMB) exists, its 3-7 independent experts meet at one of these intervals under a formal charter. Closed sessions use unblinded data and open sessions use blinded data, and the board recommends whether to continue, modify or terminate.

**Every year.** Annual reports address safety, progress, amendments and investigator's brochure (IB) updates.

**Throughout.** The PI supervises and trains staff, keeps data accurate, accounts for supplies, reports protocol deviations and stays available for FDA inspections. The sponsor supplies funding, monitoring and quality assurance, data management, study supplies and site support.

**At the end.** Sponsor closeout consists of the final report, results posting and archiving.